The guideline-generation skill of the Brand Voice plugin (built by Tribe AI for Claude Cowork) accepts four kinds of input, in any combination. The first is a discovery report from the plugin's discover-brand skill. The second is brand documents in PDF, PPTX, DOCX, MD or TXT format, either uploaded or taken from connected platforms. Conversation transcripts from Gong, Granola, manual uploads or Notion meeting notes are the third, and the fourth is direct user input about brand voice and values.